The leader of a security research group wants to bring AI into the team's analysis and engineering work. Her company has a settled way of running things in the cloud, and she doubts leadership will approve anything that means rebuilding it.

A peer's account on Anthropic's Claude on AWS page is relevant. Jonathan Echavarria, a Principal Research Scientist, said Claude Platform on AWS, Anthropic's Claude API option with AWS-native authentication and billing, simplified how his organization accessed Claude and improved the experience for key users such as its Claude Code engineers. He said it gave a practical path to integrate further frontier AI capabilities into cybersecurity and engineering workflows "while staying within our existing cloud operating model." He added that the Anthropic team was engaged and collaborative and gave his organization confidence as it expanded usage.